An outside consultant skims a client's consolidation proposal from TRES Finance, sees a rule marked HIGH and briefly assumes something is wrong. In the HTML proposal report of the `tres-rollup-rules` skill, from the TRES Finance plugin for Claude Code, high volume is a good result and never an alarm. The impact badges are green for HIGH, indigo for MEDIUM and grey for LOW. Red is reserved for actual problems in the validation status and is never used for impact. If she wants to know which candidate rollup rules were rejected, the report's skipped table includes those the review gate dropped, with reasons such as "0 matching sub-txs".